Custom compaction instructions guard against one specific failure of server-side compaction in the Claude Messages API (beta `compact-2026-01-12`), the feature that replaces a long history with a summary. When they are missing, the agent comes out of compaction with a summary of what it found but not of what it was asked. The Claude Cookbook's agentic search harness, which runs `claude-sonnet-5-5`, warns that on long questions the agent then frequently asks the user to restate the question, a response that scores zero on a benchmark.